**I already send the Managed Agents beta header, so workload authorization grants are on for me, right?**

The header isn't enough. Workload authorization grants (WAG), which let an agent in Claude Managed Agents call an OAuth-protected MCP server under its own identity, are in beta on the Claude API and available only by request. Ask for access for your organization at https://claude.com/form/workload-authorization-grants.

You're right about which header applies. WAG uses the Managed Agents beta value, `managed-agents-2026-04-01`, which HTTP requests carry like this:

```
anthropic-beta: managed-agents-2026-04-01
```

So two things are needed together: your organization's access to the WAG beta, and that header on your requests.